**Search result content blocks and documents in tool results**

Search result content blocks appear twice in the history of the Anthropic Go SDK (`anthropic-sdk-go`): version 1.5.0 (2025-07-03) added support for them, and version 1.8.0 (2025-08-08) listed them again as a feature. Documents in tool results came afterward, with version 1.11.0 on 2025-09-05, which let tool results carry documents.